A Claude Desktop user who wants all the messages of a long chat to remain on the page can switch off Dynamic conversations, and one who wants popups to wait can have them stay visible until closed by hand. In third-party (3P) deployments, both choices are in Settings under the Accessibility group, which arrived with version 18.19841.1 on 2026-12-01.